**I'd rather not use the launcher script. Can I bring up the pieces of the ACME Travel example in anthropics/commerce-agents one at a time?**

Yes. First run `npm ci` inside `examples/`, which is the npm workspace for the web apps. After that, start the API with uvicorn and each web app with `npm run dev`:

```bash
uvicorn travel.api.main:app --app-dir examples --reload --port 8001
(cd examples/travel/storefront-web && npm run dev)     # :3001
(cd examples/travel/merchant-web && npm run dev)       # :3101
```

The API listens on port 8001. The storefront in `examples/travel/storefront-web` serves on port 3001, and the merchant portal in `examples/travel/merchant-web` serves on port 3101. This is the manual alternative to `python scripts/run_demo.py travel`.